**Q: I assumed the MCP server is what calls Claude. A colleague says it's the MCP client. Who's right?**

Neither. In an application that uses a Model Context Protocol (MCP) client with Claude, your own server sends the requests to Claude.

The roles divide like this. The MCP client lives inside your server and handles communication with MCP servers. The MCP server provides tools and calls the outside service, such as GitHub. Your server talks to Claude: it sends the initial request with the user's question and the available tools, receives Claude's tool use request, asks the MCP client to run the tool, and then sends Claude a follow-up request with the tool results.